**Q: Weird bug with the Claude Agent SDK in Python. I interrupt a task, send a new prompt right away, loop over `receive_response()`, and get output from the old task. What's going on?**

That is the expected result of this sequence with `ClaudeSDKClient`:

```python
await client.interrupt()
await client.query("Just say hello instead")
async for message in client.receive_response():
    print(message)  # the interrupted task's messages
```

When a new query goes out immediately after `interrupt()` and `receive_response()` is called only once, you receive the interrupted task's messages, not the new query's response. `interrupt()` doesn't clear the buffer, and `receive_response()` stops at the first `ResultMessage` it reaches, which is the old task's. Add a draining loop before the new query:

```python
await client.interrupt()
async for message in client.receive_response():
    pass  # drain
await client.query("Just say hello instead")
async for message in client.receive_response():
    print(message)
```